**Keeping provider builds consistent when deploying Claude apps gateway on AWS with Terraform**

Provider upgrades become reviewable diffs, and hashes stay continuous across machines and CI, when a lock file covering every platform is committed. The Claude apps gateway AWS Terraform module in anthropics/claude-code needs this because `versions.tf` only pins version ranges, which leaves the registry free to serve the newest build within range. Its README advises generating the lock one time for linux_amd64, linux_arm64, darwin_amd64, darwin_arm64 and windows_amd64, removing the `.gitignore` entry for `.terraform.lock.hcl`, and committing that file. The command that generates it is `terraform providers lock`, with one `-platform=` flag per platform.